**Is there any record of MCP tunnel token activity, or only when the token actually changes?**

Both viewing and changing leave a record. For MCP tunnels on Claude Platform (research preview), every reveal of the tunnel token and every rotation is written to your organization's Compliance API activity log. A reveal happens when someone clicks the eye icon (**Show token**) in the **Connection** section of the tunnel's detail page in the Claude Console. A rotation happens with **Rotate token**, which invalidates the current token and issues a new one. If an admin reveals the token on Monday and rotates it on Friday, the log holds both events.